Token providers make Workload Identity Federation (WIF) refresh automatic in the Anthropic SDKs. On Google Cloud, a provider returns a fresh identity token from the metadata server; before expiry, the SDK calls it again and repeats the exchange for a Claude API access token. Shell scripts handle this themselves. One that runs longer than the access token's `expires_in` must refresh on a timer and redo the exchange.